**Does `artifact_type: "code"` mean it came from Claude Code?**

*I'm counting Claude Code usage by tallying Artifacts typed `code`. Valid?*

No. In results from the Claude Compliance API's `GET /v1/compliance/apps/code/artifacts`, `code` marks a page or site that was not made from an Artifact type, whichever Claude product it came from, for example Claude Code, chat or Cowork. The remaining values name the built-in type that the Artifact was made from:

- `claude_docs`: Claude Docs
- `claude_slides`: Slides
- `claude_design`: Design
- `claude_design_systems`: a design system
- `claude_motion`: Motion
- `claude_dashboards`: Dashboards
- `claude_sheets`: Claude Sheets
- `other`: a built-in type that this list does not name yet

A tally of `code` would mix Claude Code pages with those from other products.